Amazon Bedrock was the AWS service through which Perplexity served Claude models to its users, according to Anthropic's customer story about the company. Perplexity, a conversational answer engine, used Bedrock for Claude on both the free and the paid versions of its search engine. The Claude models ran alongside large language models (LLMs) that Perplexity had developed internally.